A chemistry tutoring app built on the Claude API is scored against a popular public question set. Accuracy has stalled for a month whatever the developer changes, and she assumes that such a well-known answer key must be right.

That assumption needs testing. Widely used benchmarks routinely carry meaningful label error, and wrong labels cap measurable accuracy for reasons that have nothing to do with the model. A correct answer gets marked wrong whenever the key disagrees with it.

The eval check for ground-truth labels, the expected answers that outputs are scored against, is small: sample ten cases and independently re-derive the expected answers. For the tutoring app, she works ten problems from scratch and compares her results with the key. Any mismatch points to a label worth examining before she spends more effort on prompts.